Predicting how a model will actually perform in production is something most teams shipping AI products can't get their evals (evaluations) to do. That is the claim that opens the description of a Code with Claude session on evaluating Replit Agent. The same description says Replit's team closed this gap, and Michele Catasta, who is Replit's President & Head of AI, used the session to share how. The benchmark his team closed it with is called ViBench.